The **Subject prefix** in Claude Tag is the start of every agent subject in an organization: `wimse://identity.anthropic.com/org/<your organization ID>/agent/`. It is the check to apply when a subject has to be learned from received identity tokens or cloud provider logs. That need arises where the console displays no subject, in cases such as a Slack Connect channel, a group DM, or a direct message from a member without a Claude account, and for older threads, which can use a subject other than the displayed one. Confirm the value begins with the prefix before adding it to a rule.